**Six options for a legacy system**

Rehost, Replatform, Refactor, Rearchitect, Rebuild and Replace are the six patterns from which a single recommendation is chosen when a legacy system is assessed with the code-modernization plugin for Claude Code. The recommendation is justified in one paragraph and names the command it leads to. Making this choice is a job of the modernize-assess command, which records it in `ASSESSMENT.md` under the heading Recommended Modernization Pattern.